"Additional permissions" are defined in section 7 of the GNU GPL v3.0 as terms that supplement the License by making exceptions from one or more of its conditions. Those applicable to the entire Program are treated as though included in the License, to the extent they are valid under applicable law. If they apply only to part of the Program, that part may be used separately under those permissions, but the entire Program remains governed by the License without regard to them. THIRD_PARTY_NOTICES.md in the anthropics/skills repository reproduces this license for FFmpeg 7.0.2.